Someone who wants to find, create or retrieve ClickUp tasks and documents by writing plain-language requests to Claude can look to the Claude marketplace on claude.com. The same natural language commands also cover adding comments and tracking time. The marketplace entry that offers these capabilities is the plugin named ClickUp, whose description reads: "Search, create, and retrieve tasks and documents, add comments, and track time through natural language commands."